**Q: The server asked my client for more input, I retried the request with the answers, and now I've finally got a result. It took several trips to get it, so surely I can keep it in the cache?**

Don't store it. Version 2026-07-28 of the Model Context Protocol (MCP) specification says that results produced by retrying a request through the multi round-trip requests mechanism MUST NOT be cached. You can recognize these retries because they carry `inputResponses` or `requestState`.

The reason lies in the cache key, which is the request method plus the parameters that affect the result, such as `uri` or `cursor`. A retried result depends on inputs that are not part of that key. Check outgoing requests for either field and skip the cache write whenever one is present.